For a Claude message thread to be summarized once it reaches a token trigger, the setup must be present from the create request onward and repeated unchanged each time, with the same `trigger` value. Nothing differs in the thread's behavior until the trigger is reached. The fixed fields for this threshold compaction setup are the `compact_20260112` edit and two beta headers, `compact-2026-01-12` and `message-threads-2026-08-12`.